**Q: Am I reading this correctly that on the morning-plant-pulse short Operations page, Safety comes even before the line about data freshness?**

Yes. On the short Operations page, the per-day HTML file from the Claude for Manufacturing plugin, Safety always appears and sits above the freshness line, as on the full Operations page. The reason is the safety rule in step 7 of the daily-production-report skill, which outranks every other ordering rule. Safety lists each machine to lock out, each diagnosis record that is safety-flagged or blocked for a missing flag, why a seized machine may be missing, and the standing lockout line (`lockout` in `compute-engine.md`).